**Is there a way to make Claude follow the same rules for everyone at my company? And would those rules carry over into the Excel and Word versions?**

Yes to the first part, no to the second. On Claude Team and Enterprise plans, owners can set organization instructions, which are custom instructions that Claude follows across the whole organization. They apply in three places: chat, Claude Cowork, and Claude Code.

The Office products are excluded. Organization instructions don't apply in Claude for Excel, Claude for PowerPoint, Claude for Word, or Claude for Outlook. If you write a rule such as "Use active voice," expect it to shape your colleagues' chat, Cowork, and Claude Code sessions, but don't count on it inside those four products.